`max_items` is one of two optional arguments on the `anthropic_beta_claude_tag_bundles` data source in the Anthropic Terraform provider (public beta); the other is `betas`. It is a Number that sets the maximum number of items to fetch. When `max_items` is left unset, or is set to 0, the data source fetches all items. This example fetches at most ten Claude Tag Bundles:

```hcl
data "anthropic_beta_claude_tag_bundles" "example" {
  max_items = 10
}
```